**Second request in Python: do I repeat `tools` and `betas`?**

*Sonnet built my Go worker pool with the advisor's help. Now I want to ask for one more change.*

Repeat both. For the advisor tool (beta) in the Anthropic Python SDK, append the previous `response.content` whole, so any `advisor_tool_result` blocks travel with it. Then add the new user message and call again. Here `client`, `messages` and `response` come from your first request, `claude-sonnet-5` is the executor, and `claude-opus-5-6` is the advisor:

```python
tools = [
    {"type": "advisor_20260301", "name": "advisor", "model": "claude-opus-5-6"}
]

messages.append({"role": "assistant", "content": response.content})
messages.append({"role": "user", "content": "Now add a max-in-flight limit of 10."})

response = client.beta.messages.create(
    model="claude-sonnet-5",
    max_tokens=16000,
    betas=["advisor-tool-2026-03-01"],
    tools=tools,
    messages=messages,
)
```